File mounting, GitHub repository mounting, and the sandbox lifecycle change owners with the environment type in Claude Managed Agents (beta). Anthropic manages all three in a cloud environment, where it also runs the sandbox (the agent's isolated workspace). In a self-hosted sandbox, which runs on your infrastructure, you manage all three yourself.